**Q: Is `result.result.error.error` a typo? I saw it in Python code that handles Claude batch failures.**

It's correct. For an `"errored"` result from the Message Batches API, the Anthropic Python SDK nests the API error at `result.result.error.error`. That object's `type` tells you how to respond:

```python
for result in client.messages.batches.results(message_batch.id):
    if result.result.type == "errored":
        api_error = result.result.error.error
        if api_error.type == "invalid_request_error":
            print(f"[{result.custom_id}] Fix the request, then retry")
        else:
            print(f"[{result.custom_id}] Server error, safe to retry")
```

An `"invalid_request_error"` is a validation error, so the request has to be fixed before you retry it. Any other type is a server error, which is safe to retry. In the snippet, `client` is an `anthropic.Anthropic()` instance and `message_batch` is your batch.